**Q: I've always assumed scientists are mostly skeptical of AI and don't want it near their research. Isn't that what Anthropic found?**

No. Anthropic's internal research pointed the other way on demand: 91% of scientists wanted more AI in their research. The hesitation showed up elsewhere, since 79% named trust and reliability as their number-one barrier to adoption. Anthropic drew these findings from interviews with researchers in chemistry, physics, biology, and computational fields, and reports them in the foreword of its product guide for Claude Science, its beta application for life science work. So the picture Anthropic describes is one of scientists who want more AI but whose leading obstacle is whether they can trust and rely on it.